**When a stray `/stream` explains the hang**

An unwanted `/stream` at the end of a URL is one likely reason that a Claude Managed Agents poll delivers headers and then sits open, because `GET /v1/sessions/{id}/events/stream` is a long-lived connection. A server-side stall is the second likely reason, and the right step is to report it. In neither case are client settings to blame. The call that was meant, and that should respond at once, is the paginated `GET /v1/sessions/{id}/events`.